**Decision guide: which Compliance Access Key should a Security posture job use?**

Before automating reads of Security posture results through Anthropic's Compliance API, decide how many organizations the job must cover. The endpoint is `GET /v1/compliance/organizations/{organization_id}/security_posture` on `https://api.anthropic.com`. It evaluates the named organization's security controls when the request arrives and returns entries for most of them, so the list is not a full inventory of every control.

*Start with the scope.* Whichever key you choose must be a Compliance Access Key that covers the organization and holds either `read:compliance_org_data` or `read:org_audit`. One of the two is enough.

*If the job watches one organization,* a key for that single organization works. Such a key can put only its own organization in the path.

*If the job reports on several linked organizations,* a key for the parent organization fits, because it can name any linked organization. The alternative is a separate single-organization key for each one.

*Plan the number of calls.* A parent key does not widen a response: one request reads one organization. Covering six linked organizations therefore takes six requests. No further requests are needed per organization, since the response is not split into pages. There is also no summary subresource and no per-control subresource, so a job that wants totals computes them from the full responses.

*Decide where the identifiers come from.* Build the job's list from List organizations and use each linked organization's `uuid` as `organization_id`. The endpoint answers 404 to every other value, so a label from an internal spreadsheet cannot stand in for the `uuid`.